**Weekly report and inbox triage in Claude Cowork, compared**

Anthropic's Claude Cowork product guide presents two use cases that both end in drafts, prepared in different ways.

| | Recurring report | Inbox triage |
|---|---|---|
| Illustrative user | Engineering manager writing a Friday update | Chief of staff with 120 unread emails after a long weekend |
| Inputs | Template file, Asana board, metrics CSV, Slack blockers channel | Unread Gmail from the last 72 hours |
| Output | Filled-in draft in the template's structure | Triage summary plus a file of draft replies |
| Preparation advised | Build the template once and reuse it weekly | Give a rundown of important people and projects |

The report prompt names each source:

```
Draft this week's eng update in the format of ~/Reports/weekly-template.md. Pull shipped items from my Asana "Done this week" section, key metrics from the CSV at ~/Reports/metrics.csv, and blockers from the #eng-blockers Slack channel since Monday. Save as weekly-update-2026-04-10.md.
```

The guide says this draft is grounded in real files and real messages. It also recommends scheduled tasks, which let Claude Cowork start the draft automatically, for example each Friday morning so that it is already waiting.

The triage prompt supplies four labels: "needs a response today," "can wait a week," "FYI only," and "escalate to [exec]." According to the guide, adding a rundown of who and what matters sorts signal from noise far more accurately than category rules by themselves. Otherwise Claude Cowork has to guess importance from subject lines and sender domains, which works for clear cases but loses nuance. On sending, the guide states that Claude Cowork will never send email for the user without explicit confirmation on each send.